`PreToolUse` and `PostToolUse` are the two hooks included in the Agentforce ADLC plugin, which the Claude marketplace lists for the Agentforce Agent Development Life Cycle. `PreToolUse` runs before a tool call, and `PostToolUse` runs after a tool call. They are packaged with the plugin's seven skills and four agents.